**Worked example: an OpenTelemetry coverage audit for four Claude services**

A company sends OpenTelemetry traces to one observability platform and wants to know which of its Claude workloads can join in. OpenTelemetry is a vendor-neutral standard in which a trace records one request and each span records a step, such as a model request. An engineer goes through four services.

The first is a support assistant that calls the Messages API on Microsoft Foundry. It passes: Foundry has OpenTelemetry tracing available for the Messages API, whichever model the assistant uses.

The second is a document summarizer that calls the Messages API on Amazon Bedrock (bedrock-runtime). It passes as well. That platform, like Amazon Bedrock itself, offers Messages API tracing on all models.

The third is an issue-triage agent that runs as Managed Agents sessions on the Claude API and also makes some direct Messages API calls. Both halves pass, since the Claude API has tracing available for the two APIs on all models.

The fourth is still a proposal: a new agent built on Managed Agents, which the team would like to host next to the first or second service. Here the audit raises a flag. Microsoft Foundry does not list Managed Agents for tracing, and neither does either Bedrock offering.

The result shows a pattern. Every Messages API workload passed because that API can be traced on all seven platforms: the Claude API, Claude Platform on AWS, both Claude Models on Google Cloud offerings (Anthropic managed and Google managed), Amazon Bedrock, Amazon Bedrock (bedrock-runtime) and Microsoft Foundry. Only the proposed Managed Agents service needs a different platform.